A project coordinator at an online course provider once saw ads go live pointing to a page that didn't exist yet. For the next launch he wants a schedule that shows what must come before what.

The campaign-plan skill in Anthropic's Marketing plugin includes a content calendar in its brief. It runs week by week, or day by day for short campaigns. It shows what to produce each week, which channel each piece targets, key milestones and deadlines, and dependencies between pieces. The skill's own example of a dependency is "landing page must be live before paid ads launch".

The calendar is formatted as a table with five columns:

```
| Week | Content Piece | Channel | Owner/Notes | Status |
|---|---|---|---|---|
```

He gets it as the fifth section of the brief after running `/campaign-plan`.